A discounted cash flow (DCF) model built on live yield curves, a morning note drafted with real-time news, a portfolio rebalanced with current cross-asset pricing and a deal analysed with actual financing economics are the four examples that one Claude marketplace listing offers. By that listing's account, the orchestration falls to Claude and the institutional-grade content comes from LSEG. The product it describes is the LSEG plugin for Claude.